Do the numbers match from slide to slide, does the narrative line up with the data, and is the language polished? Those are among the points on which one component of Claude's Pitch Agent plugin reviews a pitch deck or client-ready presentation. The marketplace listing describes it as an investment banking presentation quality checker and names it `ib-check-deck`.